Who decides whether Skills are on when Claude is used through a Team or Enterprise plan? An organization Owner does. The same person also controls Code execution and file creation, which must be turned on for Skills (reusable work approaches that Claude loads automatically) to run. To manage either one, the Owner goes to Organization settings, opens Plugins & skills, and selects the Policy tab.